**Decision guide: move a prompt rule, question it or keep it**

When the subagents of the single-agent-loop-kit support-desk example fold into one main agent, each prompt rule needs a destination. The plan from the example's "as-tool" run (audit of 2026-10-09) treats its rules as follows.

**The rule is a hard limit that the backend does not enforce: put it in a tool.** Nothing in `create_return` requires that `check_return_eligibility` returned eligible first, so only the returns prompt stands in the way of an unchecked return. The ban on revealing a full address is in a similar position: `get_account` and `update_shipping_address` both send back the full address, and the ban lasts only while the account and router prompts both carry it.

**The rule conflicts or has aged: flag it.** "Always call orders before shipping" collides with "route to shipping first", and the latter is unworkable because shipping refuses without a tracking id. Merging the two agents eliminates both lines. "Route to returns even if they also ask about something else" invites dropping the other half of a two-part request. The brand rule "warm and concise" is set against a fixed closing line on every reply. The plan describes "Think step by step", found in `router.md` and `returns.md`, as written for older models.

**The rule describes the work itself: carry it over unchanged.** Dates keep the form "October 3". In diagnostics, ERR lines matter, WARN lines are informational, the answer is five sentences and no log lines are pasted. The allowed return reasons also survive, with the plan's note that an enum on `create_return` would be a better home for them.